Enterprise Managed Auth requires the connector's authorization server to register Claude as a client in one of two ways: through a Client ID Metadata Document, or through a client that Anthropic set up for the server's URL. Dynamic Client Registration (DCR) isn't supported. This is a prerequisite to confirm before adding the feature, which connects Claude Team and Enterprise plan users without individual OAuth consent screens.